**`{"type": "stopped"}` from a session archive**

`{"type": "stopped"}` is how each open workflow run ends when an archive of its Claude Managed Agents (beta) session succeeds. A workflow run is an execution of an agent-written program that runs many agents. The stream doesn't deliver the run's `workflow_run.status_ended` after the archive, nor the `workflow_run.phase_ended` of a phase still open, so list the session's events to read them. A successful delete differs: no `workflow_run` event reports that the session's runs ended.